Luis saw a colleague's screen with the conversation on one side and live file changes on the other. He wants the same in Claude Code on his laptop, where he works in a narrow split window 90 columns across.

What he saw is the diff panel, which the `/diff` command opens beside the conversation. It has four requirements:

- Fullscreen rendering. In the classic renderer, `/diff` opens the diff dialog above the prompt instead.
- A git repository.
- A terminal at least 110 columns wide.
- Claude Code v2.1.287 or later.

Luis already uses fullscreen rendering on a version past v2.1.287, and his project is a git repository. Width is the one thing missing. He closes the split so that the terminal passes 110 columns, then runs `/diff`.